A genealogy hobbyist wants to test, from a terminal, whether Claude can pull a name out of an old parish record as parseable data. She is signed in with the `ant` CLI.

A raw HTTP request with JSON outputs (`output_config.format`) does the job:

```bash
curl https://api.anthropic.com/v1/messages \
  -H "content-type: application/json" \
  -H "Authorization: Bearer $(ant auth print-credentials --access-token)" \
  -H "anthropic-version: 2026-10-21" \
  -d '{
    "model": "claude-opus-5-6",
    "max_tokens": 1024,
    "messages": [{"role": "user", "content": "Extract the name: Baptised 1851, Mary Holt."}],
    "output_config": {"format": {"type": "json_schema", "schema": {
      "type": "object",
      "properties": {"name": {"type": "string"}},
      "required": ["name"],
      "additionalProperties": false
    }}}
  }'
```

The `Authorization` header sends the access token from her CLI sign-in. A workload, such as a CI job, uses a token from Workload Identity Federation instead. Anyone holding a Developer API key can send the key in place of the token.